Staff at a chain of veterinary clinics work staggered shifts, and the practice administrator cannot get them into one room. He is writing the message that announces Claude to everyone and wants it to offer a next step for the night-shift technician who reads it at 2 a.m. He had considered writing his own tip sheet.

Anthropic already offers self-paced courses that team members can take on their own time, which suits people whose schedules never overlap. Claude Academy recommends that admins send the course catalog with the Claude launch announcement, so that everyone has a place to keep learning. The administrator can go to "Share Anthropic courses" on the Claude Academy page "Set up and govern Claude," follow "Browse courses" to the catalog, and include it in the announcement he is drafting.